**Create new agent** is an option in the **Agent** dropdown that appears after you click **Create session** in the Claude Console. The MCP tunnels quickstart for Claude Platform (research preview) uses it to make the agent that will call a private MCP server through the tunnel. Two things follow the selection: type a name for the agent, and leave the model that the form has already filled in as it is. The tunnel is then attached to this agent under **MCP servers**.